A validity of 1825 days, an EC key on `secp384r1` and a SHA-384 signature describe the self-signed certificate authority (CA) that replaces one you supplied, with its key, to a Claude Enterprise MCP tunnel. Its subject is `CN=MCP Tunnel CA`, and its extensions are `basicConstraints=critical,CA:TRUE,pathlen:0`, `keyUsage=critical,keyCertSign,cRLSign` and `subjectKeyIdentifier=hash`. All of that, saved as `ca.crt` and `ca.key` in a fresh empty directory, comes from one OpenSSL 3 `openssl req` call.

```bash
(umask 077; openssl req -x509 -newkey ec -pkeyopt ec_paramgen_curve:secp384r1 \
  -pkeyopt ec_param_enc:named_curve -nodes -sha384 -days 1825 -keyout ca.key -out ca.crt \
  -config <(printf '%s\n' '[req]' prompt=no distinguished_name=dn x509_extensions=ca \
    '[dn]' 'CN=MCP Tunnel CA' '[ca]' basicConstraints=critical,CA:TRUE,pathlen:0 \
    keyUsage=critical,keyCertSign,cRLSign subjectKeyIdentifier=hash))
```